**Struggles, successes and surprises as input for Skill revisions**

Three kinds of behavior are worth writing down while an agent uses an existing Agent Skill: points of difficulty, points of success and decisions nobody anticipated. They should come from real work rather than staged test scenarios, so the Skill-loaded instance, Claude B, is assigned the tasks that real workflows produce. Feeding the findings into a revision, trying it, and repeating whenever a new scenario appears is the observe-refine-test cycle.